A new data analysis skill written for a specific company starts from a ready-made outline in Anthropic's data plugin. That outline leaves every company detail as a bracketed placeholder, such as `[TABLE_NAME]` or `[METRIC_1_NAME]`, and each of them has to be swapped for a real value. It lives in the anthropics/knowledge-work-plugins repository on GitHub as `skill-template.md`, one of the reference files kept by the data-context-extractor skill.